**How an uploaded spreadsheet appears in a project listing**

A user adds a spreadsheet, a PDF, and an image to a claude.ai project. When a Claude Enterprise organization lists that project's attachments through the Compliance API, each upload has an ID beginning `claude_file_`. In a project from the new projects experience, the IDs begin `claude_proj_file_` instead. The prefix changes with the kind of project, but the attachment `type` for these uploads stays `project_file`.